**Faster, more predictable frontend generations from Claude**

Quicker generation and more predictable results are the two benefits of narrowing a design prompt, according to the Claude Cookbook frontend aesthetics guide (October 21, 2025, with examples on `claude-sonnet-5-5`). You narrow it in one of two ways: direct Claude at typography, color or motion alone, or fix a single theme for the design. Either way, the narrow prompt is used instead of the full aesthetics prompt, the guide's all-purpose design block. The guide's name for this approach is isolated prompting.